To have Claude Code sessions recorded so that conversations can be linked to commits, a user must opt in, because the default is no recording. The setting to turn on is labelled "Record sessions", and Claude Code has to be restarted after it is changed. It belongs to the Diversion plugin and is reached by running:

```
/plugin configure diversion@diversion
```